**Should every tool run in parallel in a Claude API agent?**

*Question:* I inherited an agent and want the benefit of Claude calling multiple tools per response. What should I check first, and is it safe to make everything concurrent?

**Answer:** Start by confirming that the existing code doesn't disable parallel calls. Parallel tool use, where Claude calls several independent tools in one response, can't save time if the application has switched it off. As for making everything concurrent, go tool by tool. Independent lookups are good candidates. Tools with side effects, or with ordering requirements, may need to stay sequential. For example, a tool that creates an order and a tool that ships that order depend on their sequence, while two unrelated searches do not.